An individual who wants to use Claude Code, Research, Claude Science or Claude Data will not find them on Claude's Free plan. The same holds for handing off and scheduling tasks, for Claude Duet (subject to billing country), and for Claude in Chrome, Claude for Microsoft Outlook, Claude for Microsoft 365 and the beta Claude for Google Workspace. Among individual plans, every one of these is listed as included on Pro, on Max and on Ultra.